The `fto-triage` skill in Anthropic's ip-legal plugin, which gives a first look at patents that could block a product, says where to verify when a patent expires: USPTO PAIR, PatentCenter or the foreign equivalent. The check should account for term adjustments, term extensions and terminal disclaimers. On in-force status, the skill states that a US patent which has failed a 3.5-, 7.5- or 11.5-year maintenance fee is expired and not a bar.